**So we reuse one huge prompt with Claude Fable 5 all day, and someone suggested prompt caching. Is writing to the cache just billed like normal input?**

No, writes cost more than normal input and reads cost much less. Claude Fable 5's base input price is $10 per million tokens (MTok), and its prompt caching rates are:

- 5-minute cache write: $12.50 / MTok
- 1-hour cache write: $20 / MTok
- Cache read: $1 / MTok

For a 100,000-token prompt, that works out to $1.25 for a 5-minute write, $2.00 for a 1-hour write, and $0.10 per read, against $1.00 as ordinary input. The $1 read rate equals 10% of Claude Fable 5's base input price. That percentage differs by model: on Claude Fable 5.2, for example, a read costs 2.5% of base input.